A memory that goes unsaved in the Claude tab of Claude Desktop may be the result of a security check on its text that could not finish. Likewise, a freshly updated skill keeps running as its earlier version during the scan of the new one. Both behaviors were reported for v20.12914.0 (2026-12-31) under the `skillScanningEnabled` key, and the memory rule applies when it is `true`.